A small business owner who wants a list of companies matching a customer profile can get one whether or not Apollo is connected. With the connection in place, Apollo serves as the primary route; without it, the companies are found through web research, and either route is meant to end in a real list. This two-path design belongs to lead-finder, a skill in the Small Business plugin that Anthropic publishes in the anthropics/knowledge-work-plugins GitHub repository.